Before a campaign goes out, marketing manager Claire has to trace every statement in the brochure to a spec sheet. Small wording shifts, like "the fastest" where the sheet says "one of the fastest", are what she fears missing.

The fan-out plus adversarial verification pattern for Claude Code dynamic workflows fits. A workflow is a script Claude writes to coordinate subagents, and this pattern has four stages. One agent extracts the claims, one verifier per claim checks the sources in parallel, a skeptic agent challenges the verdicts, and a final agent compiles a report. Claire describes those stages in her prompt. The pattern works on any claims-versus-sources problem, including reports, marketing copy, and documentation. The same structure carries over to content migrations, triage queues, and problems that rank many things by judgment.